# Worked example: one MCP client, three stdio servers

A Model Context Protocol (MCP) client built to specification 2026-07-28 supports modern versions, which use per-request metadata, and a legacy version, which requires the `initialize` handshake. It launches three servers as subprocesses over the stdio transport. Its first message to each one is the probe `server/discover`, with the modern version it prefers set in the request's `_meta`. Each server illustrates one of the probe's three possible outcomes.

**Server A replies with a `DiscoverResult`.** That reply establishes that A is modern. The client reads `supportedVersions`, selects a version that it and the server both support, and continues.

**Server B replies with `UnsupportedProtocolVersionError`.** This is a recognized modern JSON-RPC error, so B is also modern. It just does not support the version named in `_meta`. B advertises a `supported` list, and the client switches to one of the versions in it. Although the probe returned an error, the client does not fall back to `initialize`.

**Server C writes nothing to `stdout`.** After a reasonable timeout the client concludes that C is legacy and falls back to the `initialize` handshake. Had C returned an error that is not a recognized modern one, the conclusion and the action would have been the same.

| Server | Probe outcome | Era | Client's next step |
|---|---|---|---|
| A | `DiscoverResult` | Modern | Mutually supported version from `supportedVersions` |
| B | Recognized modern error | Modern | Version from `supported`, no `initialize` |
| C | Other error or timeout | Legacy | `initialize` handshake |

Note the two field names: `supportedVersions` belongs to the successful result, and `supported` is the list advertised with the version error.